**What's left for the accountant after the tax-season-organizer example is done, and by when?**

The worked example for tax year 2024, part of the tax-season-organizer skill in Anthropic's Small Business plugin, ends with a checklist titled "Next steps for your accountant." It asks the accountant to collect the missing W-9 forms from two sample contractors, one of whom needs a full legal name obtained first. It also asks for confirmation of the corporation exemption for two vendors whose names suggest a corporation, and for confirmation of how to handle the overlap with PayPal's 1099-K for two PayPal-paid contractors. The last two items carry the deadline: file the 1099-NECs by January 31, 2025, and file the 1096 transmittal with the IRS by January 31, 2025.